**The four setup steps of the Plugins API release workflow**

The release-pipeline workflow of the Claude Enterprise Plugins API begins with setup that is done once:

1. Find the marketplace to upload into.
2. Create the plugin from the first build.
3. Check the content scan of the version to be served.
4. Pin the plugin to that version, which cannot be undone.

A separate sequence then repeats for every new build. New plugins enter at step 1. A plugin that already exists in a `manual` marketplace, pinned or unpinned, enters at step 3 after you choose the version to serve and keep its ID.